An object with the ID `uprof_011CZkZCu8hGbp5mYRQgUmz9` appears in the sample output of List User Profiles, the Claude API's beta endpoint `GET /v1/user_profiles`. It carries two timestamps (`created_at`, `updated_at`), two enforcement fields (`enforcement_status`, `enforcement_actions`), and `name`, `metadata`, `policy_attestations`, `external_user_details`, `programs` and `access_type`, the last shown as `"application"`. Its `type` field identifies the object as a user profile:

```json
"type": "user_profile"
```